Beatriz owns a Claude Security project, and a colleague she never invited has deleted one of its documents. She wonders how he was able to do that.

The Claude Compliance API activity feed (`GET /v1/compliance/activities`) records the deletion of a scan project's knowledge document as `claude_security_knowledge_document_deleted`. Its `access_via` field says how the actor was authorized:

- "owner": the scan project's owner.
- "member": an individually added member.
- "organization_share": the project is shared with the actor's organization.
- "organization_admin": an administrator of the organization's security scanning.
- "organization_capability": one of the organization's all-projects capabilities, such as "Manage all projects", which apply to every project in their workspace.

If Beatriz finds "organization_capability", her colleague acted through such a capability. The field can also hold "unspecified", and it is absent when no project relationship was involved.